**The `slack_grid_channel` level under `sources.model` and `sources.reply_mode`**

`slack_grid_channel` is a settings level under `items.sources.model` and `items.sources.reply_mode` in the `anthropic_beta_claude_tag_slack_channels` data source of the Anthropic Terraform provider, which is in public beta. It holds a read-only `slack` object with Slack's own identifiers for the channel under another workspace. `channel_id` starts with `C` or `G`, such as `C0456EFGH`, and `workspace_id` starts with `T`, such as `T0123ABCD`.

```text
items.sources.model.slack_grid_channel.slack.channel_id
items.sources.model.slack_grid_channel.slack.workspace_id
items.sources.reply_mode.slack_grid_channel.slack.channel_id
items.sources.reply_mode.slack_grid_channel.slack.workspace_id
```